**Q: What ends up in HubSpot in the canva-creator example?**

A campaign and a queue of scheduled social posts. In Stage 4 of the worked example for the canva-creator skill, from Anthropic's small-business plugin, Claude creates a HubSpot campaign with a name, a start date and an end date:

```
Campaign: "Bloom & Thread — Summer Linen 2026"
Start: Jun 2, 2026 | End: Jul 31, 2026
```

Claude then queues the sample boutique's posts and shows each one's scheduled time, channel, caption preview and status. The first three go out at 10:00 AM ET on Jun 2 (Instagram), Jun 4 (Facebook) and Jun 6 (Instagram Story), and each carries the status SCHEDULED.